Continuing a conversation with the Claude API from C# involves putting the reply back into the message history ahead of the next user message. The Claude C# SDK supports this through a block-by-block conversion: every content block `b` in the response is wrapped as `new ContentBlockParam(b.Json)`. The resulting list becomes the `Content` of an `AssistantMessageParam`.

```csharp
List<MessageParam> messages = [new UserMessageParam { Content = "Review process() in utils.py." }];
var first = await client.Messages.Create(new MessageCreateParams
{
    Model = "claude-opus-5-6", MaxTokens = 1024, Messages = messages,
});

messages.Add(new AssistantMessageParam { Content = first.Content.Select(b => new ContentBlockParam(b.Json)).ToList() });
```